**Q: I added a `Read(…)` deny rule to `disabledBuiltinTools` in Claude Desktop. My understanding is that this stops Claude from reading those files by any route, shell included. Correct?**

No, the shell is covered only in part. In Code sessions, a `Read(…)` rule in `disabledBuiltinTools` applies to Claude's file tools. For shell commands, the result depends on the sandbox and on how the rule is written.

Where the sandbox that Claude Desktop turns on is running, it hides a folder that the rule lists by its full path, such as:

```
Read(//srv/keys/**)
```

Elsewhere, some commands read a denied file with no prompt at all. Windows devices are one such place, because Claude Code doesn't sandbox shell commands there. Files that must stay secret belong where the user's OS account can't read them.